**Granting and removing additional team access in Zoom Revenue Accelerator**

Which path to call for additional team access in the Zoom Revenue Accelerator API depends on who holds the access. For the current team, these requests grant and remove it:

```
POST   /zra/team/{teamId}/access/granted-from   AddSharedFromTeams
DELETE /zra/team/{teamId}/access/granted-from   DeleteSharedFromTeams
```

For target teams, the grant and removal requests are:

```
POST   /zra/team/{teamId}/access/granted-to   AddSharedToTeams
DELETE /zra/team/{teamId}/access/granted-to   DeleteSharedToTeams
```

So the Zoom plugin's reference in anthropics/knowledge-work-plugins pairs current-team access with `granted-from` and target-team access with `granted-to`.